Sending `user.interrupt` to a Claude Managed Agents (beta) session pauses its active outcome, the rubric-graded goal set by `user.define_outcome`. The outcome receives `result: "interrupted"` and the session becomes `idle`, where it can take a new outcome or a conversational turn. The `interrupted` result is emitted even when grading had not started, and `outcome_evaluation_start_id` is an empty string in that case. One exception applies: if the session is paused at its budget, the interrupt is accepted and ignored.